**Worked example: from a waiting task to a review in ActVox**

This example follows a project lead who uses the ActVox plugin from the Claude marketplace. The tasks are illustrative, and the role of each part comes from the plugin's listing.

The lead begins by typing:

```
/actvox-inbox
```

This command lists the ActVox tasks and @mentions that are waiting for the agent. Suppose it shows two assigned tasks and one @mention. All three stay exactly as they were, because the command leaves every task and mention as it is.

Next the lead names one of the assigned tasks. That choice matters, because actvox-worker is meant to be used only after the user has picked a specific item. It works that one assignment in four stages: it takes the item, does the work in the workspace, reads the result back and submits it for review. The other task and the @mention are outside this run.

Later the lead asks for a project plan to be saved as an ActVox page. A plan is one of the document types covered by the actvox-document skill, together with briefs, memos, reports, PRDs (product requirements documents), meeting summaries and research documents. The skill researches and structures the plan, then writes the page through the actvox MCP (Model Context Protocol) server.

Finally the lead wants an interactive chart on that page. This request fits actvox-html-page, the skill for interactive charts, calculators, dashboards, comparisons and other HTML blocks. It produces one self-contained interactive_html block and checks that it renders.